**Q: Our pipeline template has a `finally` block that deletes the Claude Managed Agents session after every job. A reviewer flagged it. What's the harm?**

A: You're throwing away the debugging record. A session left in place after a run is what you open in the Console session viewer to work out what the agent did, so the better default is to keep it.

Both cleanup operations are one-way. Deleting is permanent, and archiving makes the session read-only with no unarchive. That makes them poor fits for an automatic teardown step. Drop the call from the `finally` block, and archive or delete a session only when the person who owns it explicitly asks for that.